# Onboarding note: adaptive thinking in our Google Cloud project

Welcome to the team. We call the Messages API through Claude Models on Google Cloud (Anthropic managed), and our requests use adaptive thinking, which leaves it to Claude to decide whether a request deserves reasoning and how much.

**Models you can choose.** The platform supports the feature on these models:

| Family | Versions |
| --- | --- |
| Claude Fable | 5.2, 5.1, 5 |
| Claude Mythos | 5.2, 5.1, 5 |
| Claude Opus | 5.6, 5.5, 5, 4.8, 4.7, 4.6 |
| Claude Sonnet | 5.6, 5.5, 5, 4.6 |
| Claude Haiku | 5.5 |

The Claude API supports every model in the table as well. It has one more, Claude Mythos Preview, which our platform does not list, so a prototype built on it needs another model before it moves here.

**Turning thinking off.** A Messages API request can include the following:

```json
{"thinking": {"type": "disabled"}}
```

Only models that accept the `disabled` value respond to it by switching adaptive thinking off. Check this again whenever you swap models.

**Turning thinking up.** Effort is the main control over how readily and deeply Claude thinks. If you raise it to `high`, `xhigh` or `max`, review `max_tokens` in the same change. At those levels Claude is more likely to use the whole output limit, so a tight value leaves too little room. At `max`, nothing other than `max_tokens` limits how long Claude thinks.